**`setup.skip` is `true` in our Argo CD values for the Claude Enterprise MCP tunnel. A fix told me to rerun setup. Do I flip it and leave it that way?**

Flip it, but whether it stays flipped depends on your certificate authority (CA). First set:

```yaml
setup.skip: false
```

Next, start a full sync. If the previous sync failed at setup, start this one the way the troubleshooting entry "An Argo CD sync fails at setup" describes. Finally, if you use your own CA, set `setup.skip` back to `true`.

Keep the `mcp-tunnel` Secret throughout, since it can hold a CA already on the tunnel, which setup keeps. For research preview tunnels, this applies only on release 3.0.0 or later.